Legora is a plugin listed on the Claude marketplace at claude.com/marketplace/plugins/legora. Its listing describes it as a way to bring Legora's legal intelligence into Claude and sums up its function in one line: "Ask legal questions and get grounded answers with citations." A person using Claude with the plugin can pose a legal question and get back an answer that carries citations. The marketplace page offers an "Add to Claude" link for the plugin.